**What `user.interrupt` reaches, and what it misses**

`user.interrupt`, sent to a Claude Managed Agents session with async tools, ends every script on the threads it reaches. Scripts that a refusal or an error left open are included. The server then closes those scripts' open calls and writes an error result for each one. Two things lie outside its reach: your own code that is running a custom tool carries on, and a process that a `bash` call left in the background of a cloud environment can outlive the interrupt.